Tools are the model-controlled primitive of the Model Context Protocol (MCP). A tool is a function offered by an MCP server, and control over it rests entirely with Claude. Claude decides when to call the function, then uses the returned results directly to accomplish the task at hand. This sets tools apart from resources, which the app controls, and from prompts, which the user controls.